Halfway through enrolling in a beta on Claude Platform on AWS, a developer at a document-translation agency reaches a portal prompt asking whether the organization handles health information. His internal glossary tool doesn't, so he's ready to confirm. The agency, however, has both a Business Associate Agreement (BAA) with Anthropic and Legacy Zero Data Retention (ZDR).

He should stop there. A company with both arrangements should use Enterprise Frontier Safeguards (EFS) in a new organization. It shouldn't confirm that its current organization is free of protected health information (PHI), and that holds for both routes: the Verification Portal and the Anthropic account team.

Such a confirmation creates the record that EFS access requires, and that record rules out HIPAA readiness for the organization. The glossary tool's EFS workspace belongs in the new organization and must not receive PHI.